**Microsoft Foundry and the effort parameter: two hostings, two model lists**

Claude's effort parameter governs how many tokens go into a response, counting text, tool calls and any active thinking. Microsoft Foundry supports it, but the set of eligible models depends on where the deployment is hosted.

The hosted-on-Anthropic option has the wider coverage. Microsoft Foundry (hosted on Anthropic) lists effort in the Messages API for Claude Fable 5.2, 5.1 and 5, Claude Mythos 5.2, 5.1 and 5, Claude Opus 5.6, 5.5, 5, 4.8, 4.7, 4.6 and 4.5, Claude Sonnet 5.6, 5.5, 5 and 4.6, and Claude Haiku 5.5. Claude Models on Google Cloud (Google managed) has the same eighteen models, also for the Messages API only.

Microsoft Foundry (hosted on Azure) lists seven: Claude Opus 5.5, Claude Opus 5, Claude Opus 4.8, Claude Sonnet 5.6, Claude Sonnet 5.5, Claude Sonnet 5 and Claude Haiku 5.5. The Claude Fable and Claude Mythos families do not appear on it, and Claude Opus 5.6 is missing as well.

Neither hosting lists effort for Managed Agents, so on Microsoft Foundry the control is the Messages API field `output_config.effort`. Amazon Bedrock (bedrock-runtime) and Claude Models on Google Cloud (Google managed) are Messages-only in the same way. Effort through Managed Agents is listed on four platforms: the Claude API, Amazon Bedrock, Claude Platform on AWS and Claude Models on Google Cloud (Anthropic managed).

On data handling, effort is eligible for zero data retention, though restrictions apply to Covered Models. It is also eligible for HIPAA. The endpoint to which this eligibility applies is `/v1/messages` with `effort`.